**We already have a Claude Platform organization. I heard Anthropic can bill us for the Claude usage we run through Gumloop. True?**

Yes, on one condition. Gumloop, the AI agent platform listed on the Claude Marketplace, supports linked billing, a feature that is in beta. It applies if Anthropic bills your Claude Platform organization directly. When that is the case, you can link the organization in Gumloop, and Anthropic then bills you for the Claude usage that takes place there. Check first who bills your organization, since direct billing by Anthropic is the stated requirement. The link covers Claude usage, and any subscription that Gumloop charges is billed separately.